For a year, a podcast company has tested its Claude show-notes generator with a pytest suite that logs results under field names of its own. Now the team wants the `report.html` that the claude-api skill's eval workflow (`/claude-api build-eval`) generates, and their rows don't match what the report builders read.

The skill's `shared/evals/report/SCHEMA.md` is the field reference to consult when eval results land in a different shape. It tells the team which fields the report expects.

One limit matters before anyone starts coding a translation layer. Writing a custom adapter is a feature of the full viewer, `build-report.mjs`, and that builder is not extracted with the skill, so it is usually absent. The lite builder, `build-report-lite.mjs`, is always extracted but does not offer adapters, which leaves matching the runner's output to the schema's fields.